An online tea shop wants customers to fill a cart by chatting with an assistant. Hana, its only developer, must decide who remembers what between "start my order" and "add the green tea."

The Model Context Protocol (MCP), specification version 2026-07-28, has no protocol-level session, and its non-normative guidance splits the work using a handle, an identifier returned by a creation tool. The model is responsible for carrying `basket_id` forward. The server stores the cart contents under that key and looks them up on each call.

```jsonc
// → tools/call
{ "name": "create_basket", "arguments": {} }

// ← result
{
  "content": [{ "type": "text", "text": "Created basket bsk_a1b2c3" }],
  "structuredContent": { "basket_id": "bsk_a1b2c3" }
}

// → tools/call
{
  "name": "add_item",
  "arguments": { "basket_id": "bsk_a1b2c3", "sku": "..." }
}
```

These calls are abbreviated, and every real request MUST also include the required `_meta` fields. Hana's `add_item` code reads `basket_id` from the arguments and loads that cart.